Session endpoints in the Compliance API for Claude Enterprise list sessions and return transcripts, and they are read-only. A caller cannot use them to delete a local session (one that ran on a user's machine) or a remote session (for example, Cowork in the cloud). One Compliance API action elsewhere does remove sessions: deleting a project in the new projects experience also deletes the remote sessions belonging to that project.